Swapping one bucket for another calls for a conversation with your Anthropic account team first. That swap, made under **Sealed Safety Data storage** in the Claude Console, is one route off a customer-owned Google Cloud bucket in the Enterprise Frontier Safeguards (EFS) beta. The other routes are cards, and picking either one removes the workspace from EFS. One of them, **Legacy ZDR** (Legacy Zero Data Retention), is an option only when the page lists it. The other can switch Anthropic Human Review on again for the workspace, and it is labeled **Anthropic managed**.